**Code intelligence plugins and the language server binary**

A code intelligence plugin for Claude Code connects to a language server, which gives Claude diagnostics about your code. The language server binary is something you install separately from the plugin. Claude Code spawns it by command name from your `PATH`, so a name such as `typescript-language-server` has to be found on the `PATH` of the terminal where you start `claude`.